**The `review-crew / people` check and its limits**

`review-crew / people` is the check that the pull request review crew (`pr-review-crew` in Anthropic's claude-quickstarts repository) sets in enforce mode to count human approvals on a pull request. When GitHub Actions is the check's source, it guards only against honest mistakes. The enforce-mode setup has the repository set GitHub's own count of required approvals to 0 so that the crew's check does the counting, and under that arrangement a person who sets out to skip review can do so.